anthropics/riv2025-long-horizon-coding-agent-demo, Anthropic's Long-Horizon Coding Agent Demo, is licensed under Apache 2.0. The repository holds an autonomous agent system that builds full-stack applications from GitHub issues using AWS Bedrock AgentCore and the Claude Agent SDK. It was built for AWS re:Invent 2025 and is archived: the code is provided as-is for reference, with no further updates, bug fixes or security patches.